**Permission errors in the knowledge-wiki quickstart**

The setup file skill.md for the knowledge-wiki quickstart in anthropics/claude-quickstarts names two SDK calls that can reveal an access problem with Claude Managed Agents (beta):

```python
client.beta.memory_stores.create
client.beta.agents.create
```

If either one returns a permission error, skill.md says the user should go to their organization's admin and ask two things: whether Managed Agents was turned off, and whether the key was restricted. Managed Agents is enabled by default for API organizations, so both questions concern a change from that default or a limit on the key.